**Why a Foundry install of Claude Desktop prompted once after updating**

A one-time approval request after updating to Claude Desktop v2.2553.0 (2026-09-17) affected third-party (3P) Foundry installs whose user had set the bootstrap URL personally, through Settings or a local configuration file. Refusing the request closes the app. Installs are exempt when device management delivers the value or sets the bootstrap URL, and when `trustBootstrapDelivery: true` covers that URL. The Foundry base URL and other providers' endpoints already asked in this way, and the release extended it to the required resource name, `inferenceFoundryResource`.